**Q: I assumed Anthropic's performance-report skill has benchmark numbers for every marketing channel. Is that right?**

No, only email gets benchmark ranges. The skill, which ships in the marketing plugin of the knowledge-work-plugins repository, has a reference titled "Metric Definitions and Benchmarks" that covers six areas: email marketing, social media, paid advertising (search and social), SEO/organic search, content marketing, and overall marketing/pipeline. All six tables give each metric a definition and a "What It Tells You" column. The email table alone adds a "Benchmark Range" column, with figures such as 15-30% for open rate. For social, paid, SEO, content and pipeline metrics, the skill explains what each number means but sets no range.